Python dictionaries cannot hold one key twice, so the builder of a pet-food subscription assistant found a trick for sending two routing tags to the company gateway with each Claude API request: spell the header name two ways. Since the last upgrade, the gateway sees only `renewal`.

The `anthropic` Python SDK 1.x treats header names that differ only in casing as the same header, and the later entry replaces the earlier one. Several values now go in one comma-joined string:

```python
# Before: relied on two lines being sent
extra_headers = {"X-Route": "dogs", "x-route": "renewal"}

# After
extra_headers = {"X-Route": "dogs,renewal"}
```

The same replacement applies to `default_headers`, `with_options(default_headers=...)` and `ANTHROPIC_CUSTOM_HEADERS`. The change is needed only where the code depended on both lines arriving.